**Q: My MCP server has a prompt with a "language" argument, and users keep mistyping it. Is there a built-in way to suggest values while they fill it in?**

Yes, the feature is called completion. The Model Context Protocol (MCP), in its 2026-07-28 specification, defines a standardized way for servers to offer autocompletion suggestions for arguments. It covers two kinds of targets: prompts, which are identified by name, and resource templates, which are identified by URI. While a user is entering a value for one of those arguments, your server can supply contextual suggestions. For a prompt named `code_review`, a user who has typed "py" into `language` could be offered `python`, `pytorch` and `pyside`.